**Q: When I give Claude Code a link to one of my claude.ai artifacts, does it just fetch it like any other web page?**

It depends on which tools the session has. Claude Code 2.1.277 (September 18, 2026) improved artifact link handling so that Claude reads claude.ai artifact links with the Artifact tool instead of the WebFetch tool. The condition is that the Artifact tool is available.

That release also improved the Artifact tool's permission prompts. They use shorter sentences, name pages and artifacts by title or file name, and list links after the text.